# One Custom Tool Call, in Order

This sequence follows a single call to a custom tool, declared under `tools.custom` on the `anthropic_beta_bedrock_agent` resource of the Anthropic Terraform provider. The resource is a Managed Agents agent on Amazon Bedrock. The server decides whether a call may proceed, and the client is the party that runs the tool.

**Before any call.** The tool carries a `permission_policy`, whose optional nested attributes are `always_allow`, `always_ask` and `auto`. The default is `always_allow`.

**The agent calls the tool.** The server evaluates the policy, and it does so for each call.

**The decision is published.** The call's `agent.custom_tool_use` event carries the decision in `evaluated_permission`. From here the sequence takes one of three paths.

**Path one, allow.**
1. The client runs the tool.
2. It sends `user.custom_tool_result`.

**Path two, ask.**
1. Before anything else, the client answers with `user.tool_confirmation`, naming the event id.
2. If it allowed the call, the client runs the tool.
3. It then sends `user.custom_tool_result` for that same id.

**Path three, deny.**
1. The client does not run the tool.
2. The server closes the call itself with an error result.
3. The agent continues.

On the deny path, a result that the client sends for that id anyway has no effect. The ask path is the only one of the three that involves a confirmation event, and the deny path is the only one in which the result comes from the server.